`JsonValue`, `JsonMissing.of()` and the `putAdditional` methods solve three different problems in the Anthropic Java SDK, each for a Claude API request that the typed builders don't cover. The `putAdditional` methods add undocumented parameters and, for security reasons, should receive only trusted input data. A `JsonValue` passed to the builder method of a documented JSON body parameter sets an undocumented or unsupported value, except for `model`, `maxTokens` or a non-null `thinking` on a Messages request. `JsonMissing.of()` forcibly omits a required body parameter, though only some required parameters allow it.